Lucía, an executive assistant, copies invitations from email into a spreadsheet every morning. She asks the office developer whether their Claude Agent SDK email agent demo could show the week and let her answer invites in place.

The Meeting Calendar use case in the demo's UI State and Components Specification fits her request. The specification is an undated TypeScript proposal with an unchecked checklist, so the developer should treat the use case as a design. Its persistent state has the ID `meeting_calendar`, is declared in `meeting-calendar.ts` and starts as `{ events: [] }`. The listener `calendar-invite-listener.ts` parses calendar invites.

Three components display the events: `calendar-week-view.tsx` is a week calendar, `upcoming-events-list.tsx` lists upcoming events, and `event-timeline.tsx` gives a timeline view. For Lucía's replies there are three actions: `accept-meeting.ts`, `decline-meeting.ts`, and `propose-new-time.ts`, which suggests an alternative.